**The audience rule for commercial rates in Claude for Manufacturing**

Claude for Manufacturing, a plugin in Anthropic's claude-plugins-official GitHub repository, treats commercial values such as the labor rate, the burden (overhead) rate and margin rules as sensitive. It controls them by deciding who may see them. It does not hide them altogether.

The reasoning starts from `quote-build`, the plugin's quoting skill. Its whole worth is that an estimator can see the cost basis behind a quote and defend it. A burden rate has to be multiplied by hours and the result shown, so a rate that could be written but never displayed would break the skill. Rates are therefore used and displayed on internal artifacts.

Four places may show a rate's value:

1. the internal cost-basis sheet
2. the internal margin line
3. priced downtime in the morning report
4. the approval draft in step 10 of the `onboarding` skill, once, so the plant can check what it gave

Six places may never show one: a customer-facing artifact, the readable setup summary, the config profile page, the gaps list, sample data and logs.

Some of those forbidden places still need to say something about a rate. The setup summary and the config profile page report its state, the person who gave it and the date, as in *"labor rate: confirmed, given by Pat Doyle on 2026-10-02"*. The gaps list, which tracks what setup still lacks, works by name alone: *"burden rate — not confirmed, quote-build is running on a placeholder."* A placeholder here is an estimate that the plant recorded at onboarding with a stated assumption, and the gaps-list entry names it without giving the number.